# Zoom QSS: Quality Metrics and Usage Metrics Compared

Quality of Service Subscription (QSS) is the Zoom offering that supplies near real-time quality-of-service (QoS) telemetry for Zoom Meetings, Webinars and Phone. The QSS monitoring use case in the partner-built Zoom plugin for Claude, kept in Anthropic's knowledge-work-plugins GitHub repository, describes it as a way for IT teams to monitor network quality, diagnose issues and track performance at scale. The use case sorts the telemetry into two groups.

**Quality metrics** measure performance. There are seven:

| Metric | Meaning |
|---|---|
| Bitrate | Data transfer rate |
| Latency | Network delay |
| Jitter | Latency variation |
| Packet loss | Lost data packets |
| Resolution | Video resolution |
| Frame rate | Video FPS |
| CPU usage | Client CPU load |

**Usage metrics** describe the participant's equipment and connection. There are six:

| Metric | Meaning |
|---|---|
| Device | Device type and model |
| Network | Network type and quality |
| Signaling region | Connection region |
| Client version | Zoom client version |
| Audio I/O | Audio device info |
| Video I/O | Camera info |

The two groups touch on some of the same subjects from different angles. Resolution and frame rate are quality metrics about video, while the camera information sits under usage as video I/O. CPU load on the client is a quality metric, while the client's Zoom version is a usage metric.

QSS data arrives as webhook events, at roughly one event per minute for each participant. Retention is 7 days, through the Webhook Logs API.